Whether a page supplied by an MCP server can load from outside websites in a Claude Desktop Code session depended, in v19.9903.0, on two things: the page naming the sites, and `coworkEgressAllowedHosts` permitting them. This rule came on 2026-12-10, when third-party (3P) deployments gained interactive pages from MCP servers in Code sessions.